**Does bar-prep-questions notice if I keep missing the same kind of thing?**

It is designed to. The `/law-student:bar-prep-questions` skill in Anthropic's claude-for-legal repository instructs Claude to keep a running tally of misses along three lines: subject, sub-topic, and the wrong-answer traps you fall for. After a session, Claude is to name any pattern, such as misses bunched on a single sub-topic, and suggest drilling that sub-topic on its own. The skill's sample wording is: "You missed 3 of 5 Evidence questions, all on hearsay exceptions. That's a pattern. Let's drill hearsay specifically."